**Reply to a colleague starting a first Claude API project**

Tomasz,

You asked where to find "example code" for the Claude API. That phrase could mean several things, and Anthropic keeps each in a different place.

If you mean a whole application that someone has already built with the API and that can be deployed, you want the Quickstarts. They are on GitHub, in the repository anthropics/claude-quickstarts:

```
https://github.com/anthropics/claude-quickstarts
```

If you mean samples to reproduce while writing your own program, go to the Claude Cookbook at https://platform.claude.com/cookbook. Its contents are replicable code samples and implementations. It is easy to blur these two because both involve code, but they answer different needs: a Quickstart is a deployable application, and a Cookbook entry is a sample or implementation to replicate.

You also mentioned that your manager expects this project to go to production. For that, read the use case guides. They are in-depth production guides for building common use cases with Claude, and the overview sits at https://platform.claude.com/docs/en/about-claude/use-case-guides/overview. Check there whether your project matches one of the use cases covered.

Lastly, you said that you learn better with structure than by reading other people's repositories. In that case the courses at https://academy.claude.com/courses are the right fit, since they teach building with Claude through step-by-step lessons.

Given what you told me, I would begin with a course, look through the Quickstarts for an application near your idea, and keep the Cookbook open once you are writing your own code. That order is only my suggestion.

Marta